Some MCP results differ by caller: a `resources/read` answer that depends on who is authenticated, or a list filtered for each user. Such a response can still be cached, and reuse is allowed for the same authorization context. Crossing contexts is prohibited, which means requests made with two different access tokens need two separate caches. A server following the 2026-07-28 Model Context Protocol specification signals this by setting `cacheScope` to `"private"`.